**My Claude Sonnet 5.5 request never uses `"disabled"`, only `"between_tools"`. So an error saying "thinking is disabled" must be about some other request, right?**

It can be about yours. In the Claude API's thinking-off error messages, the words "thinking is disabled" cover requests that send `"between_tools"` as well as those that send `"disabled"`. On Claude Sonnet 5.5, `"between_tools"` is the type that turns thinking off, so read such a message as applying to your call.

For error handling, problems with either thinking type arrive the same way: an HTTP 400 response with the type `invalid_request_error`. Where the message suggests that you "enable thinking", it means adaptive thinking, which you get by omitting `thinking` or sending `{"type": "adaptive"}`.